# Annotated listing: from a stdio command to Claude's final message

The program below, written with the Anthropic TypeScript SDK, lets `claude-opus-5-6` call the tools of a Model Context Protocol (MCP) server that runs on the same machine.

```typescript
import Anthropic from "@anthropic-ai/sdk";
import { mcpTools } from "@anthropic-ai/sdk/helpers/beta/mcp"; // (1)
import { Client } from "@modelcontextprotocol/sdk/client/index.js";
import { StdioClientTransport } from "@modelcontextprotocol/sdk/client/stdio.js";

const anthropic = new Anthropic();

const transport = new StdioClientTransport({ command: "mcp-server", args: [] }); // (2)
const mcpClient = new Client({ name: "my-client", version: "1.0.0" });
await mcpClient.connect(transport); // (3)

const { tools } = await mcpClient.listTools();
const finalMessage = await anthropic.beta.messages.toolRunner({ // (4)
  model: "claude-opus-5-6",
  max_tokens: 1024,
  messages: [{ role: "user", content: "Use the available tools" }],
  tools: mcpTools(tools, mcpClient) // (5)
});
console.log(finalMessage.content);
```

1. This beta module also exports `mcpMessages`, `mcpResourceToContent` and `mcpResourceToFile`. The four translate MCP tools, prompts and resources into Claude API types, which spares you hand-written conversion code.
2. A stdio transport means that the server is local, and that is the reason for using the helpers here. The Claude API's `mcp_servers` parameter is meant for remote servers reachable by URL when tool support is all you need. Prompts, resources and finer control of the connection also call for the helpers.
3. The transport and client come from `@modelcontextprotocol/sdk`, not from Anthropic's package. Connect before listing anything.
4. The tool runner, in the `beta` namespace, hands each input that the model generates to the matching tool and returns the result to the model.
5. `mcpTools()` receives two arguments: the listed tools and the client. Should one of these tools return something the Claude API doesn't support, such as a resource link, `toolRunner()` reports it to Claude as a tool result with `is_error: true`. By contrast, `mcpMessages()` and `mcpResourceToContent()` throw `UnsupportedMCPValueError` for such values.